The Claude Marketplace is Anthropic's single destination for offerings built around Claude. Anthropic announced on September 23, 2026 that it was live as of that day. It brings three kinds of listings into one place: plugins and connectors, agents and products, and service partners. The announcement was published under the Claude Platform product and addressed both customers looking for tools and partners looking to be listed.